An insurance company has switched off local Claude Desktop tools for everyone, but claims adjuster Renaud finds that his still run, although he can no longer browse for new ones. His laptop carries a managed setting from an earlier pilot.

The company turned on **Block all desktop extensions**, a beta Enterprise control for Claude Desktop 4.29.0 or later that stops desktop extensions (local MCP servers) and hides the extension directory. Renaud's laptop already has the device key `isDesktopExtensionEnabled`, a setting installed by a device management tool. When that key is already set on a computer, it decides whether extensions work there, even when its value is `true`. His value is `true`, so his extensions keep working.

The directory is a separate matter. It stays hidden under the block unless `isDesktopExtensionDirectoryEnabled` is also set to `true`. To stop Renaud's extensions, IT changes `isDesktopExtensionEnabled` to `false`.